# Worked Example: Three Tool Calls in One Turn (Claude Managed Agents, Python SDK)

Suppose a release agent in Claude Managed Agents (beta, under `client.beta`) has three custom tools, meaning tools that your own client runs. During one turn the session stream delivers three `agent.custom_tool_use` events. Each one carries `name` (the tool), `input` (its arguments) and `evaluated_permission`, which is allow, ask or deny and determines the client's response. You write `call_tool(name, input)` and `approved_by_user(name, input)` yourself. Permission policies on custom tools first appeared in `anthropic` 2.19.0.

**Call 1: `run_tests`, allow.** The client runs the tool and returns the output. No confirmation event is involved.

```python
def send_result(event):
    client.beta.sessions.events.send(
        session.id,
        events=[{
            "type": "user.custom_tool_result",
            "custom_tool_use_id": event.id,
            "content": [{"type": "text", "text": call_tool(event.name, event.input)}],
        }],
    )
```

**Call 2: `publish_build`, ask.** The decision goes to the server first. The tool runs, and a result is sent, only when the answer was yes.

```python
approved = approved_by_user(event.name, event.input)
client.beta.sessions.events.send(
    session.id,
    events=[{
        "type": "user.tool_confirmation",
        "tool_use_id": event.id,
        "result": "allow" if approved else "deny",
    }],
)
if approved:
    send_result(event)
```

**Call 3: `delete_branch`, deny.** Nothing is executed and nothing is sent. The server answers a denied call itself.

**Idle events along the way.** A `session.status_idle` event whose `stop_reason.type` is `requires_action` means that the session is waiting on the client, so the loop keeps reading. It exits on an idle event only when the stop reason is something else:

```python
with client.beta.sessions.events.stream(session.id) as stream:
    for event in stream:
        match event.type:
            case "agent.custom_tool_use":
                ...  # branch on event.evaluated_permission as above
            case "session.status_idle" if event.stop_reason.type != "requires_action":
                break
```